`values.yaml` and the name `mcp-tunnel` are the defaults behind the Helm commands for removing one install of a Claude Enterprise MCP tunnel, unless a step says otherwise. Docker Compose commands instead assume that you are in the install's deployment directory. For an install that was given another install name, put that name in place of `mcp-tunnel` in each of its steps and commands.